Looking at February's Claude project activity, a workspace administrator finds two oddities. Some rows have no name, and a project that was busy that month is marked as archived.

Both follow from how Get Project Usage, the beta Claude API endpoint `GET /v1/organizations/analytics/projects` (Claude Enterprise plan, `read:analytics` key scope, new projects experience), describes projects. `project_name` is the name a member gave the project, and it is null when the project has no name, is private, is deleted or cannot be resolved. He can label such rows by `project_id`, the tagged identifier in the form `chan_...`.

`project_status` shows the project's state now, not on the requested day, so the archived label says nothing about February. Its values are `active` and `archived`, or null when the project is deleted or cannot be resolved. More values may be added, which his script should tolerate.